**How much Python do I have to rewrite to go from the Anthropic managed Google Cloud offering to the Google managed one?**

Mostly the import and the client construction. Code for Claude Models on Google Cloud (Anthropic managed) looks like this:

```python
from anthropic import AnthropicGoogleCloud

client = AnthropicGoogleCloud()
```

For Claude Models on Google Cloud (Google managed), on the global endpoint, it becomes:

```python
from anthropic import AnthropicVertex

client = AnthropicVertex(project_id="MY_PROJECT_ID", region="global")
```

Substitute your own project ID for `MY_PROJECT_ID`. The new client comes from `pip install -U "anthropic[vertex]"`. Your Messages API calls remain as written, with two exceptions to check: model IDs, and features that the Google managed offering doesn't support. Any cURL requests take more work, because the URL, the headers and the body all change.